During a science lab, a middle-school teacher walks the room with a clipboard and jots notes on what students are doing. The sheet is for an adult, so he half expects a plain document. The `k12-lesson-plan-creation` skill in Anthropic's anthropics/k12-teacher-skills repository decides otherwise. Its file `rendering/claude-artifact.md` tells Claude to make the observation template as Design pages, the US-Letter pages on a Design canvas that print as laid out, because the teacher writes on it during class.

The file settles two more cases of the choice between a Claude Doc and Design pages. When Claude Docs functionality is unavailable, every document in the lesson becomes Design pages. When Claude is uncertain which format a document needs, the instruction is to go with Design pages.